**Workload authorization grant: who signs it and who prepares for it**

The term *workload authorization grant* names the JWT that a self-hosted Claude Managed Agents deployment signs and presents to an OAuth authorization server. In return, the deployment receives an access token that an agent uses at an MCP server. Two people prepare the receiving side. The authorization server's administrator establishes trust in the deployment, while the MCP server's owner publishes metadata and checks the tokens that arrive.